Rafael's collector storage is filling up, so he capped the length of telemetry values across the organization. Afterwards he still sees very long prompts in the exported data. The field he set is **Telemetry attribute length limit**, one of the OTLP fields on the **Telemetry & updates** page under **Organization settings > Desktop 3P** in the Enterprise Admin Console. In Claude Code 2.1.339 and later, it sets the content length limit for terminal sessions, and its value replaces a limit that the developer or the computer sets. Earlier versions ignore the field. The long values come from an exception: while the field is set, prompts, `tool_parameters`, and tool errors have no length limit, even if the computer sets one. Rafael has to budget storage for those three at full length while the field stays set.